Does `claude-mythos-preview` accept a JSON schema and return a response that follows it? Yes, and so do the other three supported Mythos models, `claude-mythos-5`, `claude-mythos-5-1` and `claude-mythos-5-2`. The Fable family adds `claude-fable-5`, `claude-fable-5-1` and `claude-fable-5-2`. A developer using any of these seven can turn unstructured text, such as an invoice, into fields that code can read. The stable Claude Platform feature behind this is structured outputs.